**Q: I was told Confluence's REST API can answer a comment attached to highlighted text but can't attach a comment to a fresh highlight. Is that accurate?**

That matches the Confluence Cloud REST API reference in the confluence-api skill of Anthropic's claude-tag-plugins repository. It describes two types of comments. Footer comments form a page-level thread at the bottom of the page. Inline comments, the type you're describing, are anchored to highlighted text and are created from the editor. According to the reference, the API can read inline comments and reply to them, but it can't anchor a new selection. The two types have separate v2 resources: `/api/v2/footer-comments` for the thread at the bottom and `/api/v2/inline-comments` for the anchored ones.